Keeping the team as flat as possible is one of the Claude Code core team principles that Fiona Fung described at Code w/ Claude SF 2026. When she joined, she wanted every manager to start as an individual contributor (IC), learn to be an effective engineer on the team by shipping, and understand what it is like to be an engineer at Anthropic. The team had one overall mission across Claude Code and Claude Cowork. Managers supported pods (small sub-teams) of work while keeping the team agile so people could move to where the work was.